Halfway through a set of Claude Console instructions, the developer of a language-learning app realizes that his app doesn't call Claude that way. It uses Claude in Microsoft Foundry. He wants to start using a model that comes with a 30-day data-keeping requirement, he is fine with that period, and he needs the right setup path.

The model belongs to Anthropic's Covered Models, which require 30-day data retention unless a customer qualifies to use them with zero data retention. To use them on Foundry with 30-day retention, the Claude Console steps are not the ones to follow.

The instructions he needs are in the support article "Data retention practices for Covered Models":

https://support.claude.com/en/articles/15425996-data-retention-practices-for-covered-models

Had he wanted zero data retention instead, the step would be asking his Anthropic account team whether he qualifies.